**Comparison: `/analyze` with and without a data warehouse**

The `/analyze` skill in Anthropic's Data Analyst plugin (repository anthropics/knowledge-work-plugins) answers data questions asked in natural language. Before fetching anything, it tells Claude to establish the data requirements, meaning which tables, metrics, dimensions and time ranges the question needs, and the output format, which can be a number, table, chart, narrative or a combination. How the data is then gathered depends on whether a data warehouse MCP server, the connection that lets Claude query a warehouse directly, is available.

**Warehouse connected.** Claude is instructed to do the retrieval itself. It explores the schema for relevant tables and columns, writes one or more SQL queries, executes them and retrieves the results. If a query fails, the instruction is to debug and retry, checking column names, table references and the syntax of the specific SQL dialect. If results look unexpected, Claude is to run sanity checks before going further.

**No warehouse connected.** The user supplies the data, and the skill has Claude ask for it in one of three ways. The user can paste query results directly, upload a CSV or Excel file, or describe the schema so that Claude can write queries for the user to run. For queries that will be run manually, Claude is told to use the `sql-queries` skill for dialect-specific best practices. Analysis proceeds once the data has been provided.

**What the user can do.** The skill's tips ask users to be specific about time ranges, segments or metrics when possible, and to mention table names if they know them, which speeds up the process. It also notes that Claude may break a complex question into multiple queries.